A workshop instructor has written a short demonstration and wants to add it to the Go library she teaches with, then check that it runs. The library is the Anthropic SDK for Go, and she is working in a clone of anthropics/anthropic-sdk-go.

The repository's CONTRIBUTING.md shows the layout. A new example goes at `examples/<your-example>/main.go`, where `<your-example>` is the name she picks for the directory. The file is a `package main` program with a `main` function:

```go
package main

func main() {
  // ...
}
```

She runs it with:

```sh
$ go run ./examples/<your-example>
```

The SDK's code generator does not modify files in `examples/`, so she can add to the directory and edit what is there freely.